Merchants want more say in how AI engages their customers, according to one payments partner on Anthropic's blueprint for building commerce agents on Claude. That partner's stated aim is for merchants to offer better customer experiences without giving up their customer relationships, by pairing Claude's intelligence with its own network's "trust, security, and global reach." The partner is Visa, whose statement appears in Anthropic's article "Building commerce agents with Claude."